**Q: The returns fold in single-agent-loop-kit makes `create_return` refuse forbidden returns. The 2026-10-08 example run proved that works, and proved the returns skill helps, didn't it?**

It proved neither. The eval used in that run of the Tamberwick Home support-desk example never attempted a return that the policy forbids. The refusal now built into `create_return` is therefore proven by the unit test included in the diff, `fold-returns.diff`, and not by the run.

As for the skill, the check that compares results with and without it was not finished. The records in `examples/support-desk/example-run/` of `anthropics/single-agent-loop-kit` accordingly offer no evidence on whether the returns skill earns its place.